Six features are named as unavailable in Claude for Foundation Models: prompt caching controls, stop sequences, batch processing, the Files API, token counting and beta headers. They are examples, and the list is not exhaustive. This beta Swift package serves Claude through Apple's Foundation Models framework under a general rule: any Messages API feature that Apple's provider protocol cannot express is unavailable through it. Prompt caching itself is applied automatically, and only its controls (cache TTL and breakpoint placement) are missing.